**`"thinking": ""` is expected output**

`"thinking": ""` in a Claude Messages API response is not an error. Thinking is Claude's reasoning before it answers, and its text is hidden by default. A request to `claude-opus-5-6` with `thinking={"type": "adaptive"}` can therefore return a thinking block with an empty string and a `signature` (the full thinking, encrypted), followed by the text block with the answer:

```json
{
  "content": [
    {
      "type": "thinking",
      "thinking": "",
      "signature": "EosnCkYICxIMMb3LzNrMu..."
    },
    {
      "type": "text",
      "text": "**Apply the 25% discount first, then the $15 coupon.** You'll pay **$81.00**. ..."
    }
  ]
}
```